A wall display in a drone-mapping startup's office has room for ten lines of Claude spend. The developer set `limit` to 10 on a raw HTTP call, and the response spilled far past the bottom of the screen.

The call went to `GET /v1/organizations/analytics/cost` in the beta Usage and Cost Analytics API, grouped by `model`, `cost_type`, and `token_type`. `limit` doesn't apply to those last two dimensions, which split rows by kind of charge and by kind of token. A page can therefore hold more than `limit` rows whenever either is present, and that grouping yields eight rows for each model.

The display code should trim the list itself, or remove `cost_type` and `token_type` from `group_by[]` if the split isn't needed. Switching to the SDK wouldn't cap the output either: it fetches the remaining pages as results are read, so `limit` there sets only the page size.